Should the web address be typed twice? That question stalls a developer who is connecting a board-game café's table and lending system to an assistant. She has declared her tool server with its URL, and her draft repeats that URL in the agent's tool list.

It belongs in one place only. In Managed Agents on Claude Platform, an `mcp_toolset` entry in the agent's `tools` array points to its MCP server by name and carries no URL. Its `mcp_server_name` repeats the `name` given in `mcp_servers`. In the TypeScript SDK, where the call sits under `client.beta`, the string `"my-tools"` is the link between the two entries:

```typescript
const agent = await client.beta.agents.create({
  name: "MCP Agent",
  model: "claude-opus-5-6",
  mcp_servers: [
    { type: "url", name: "my-tools", url: "https://my-mcp-server.example.com/sse" },
  ],
  tools: [{ type: "mcp_toolset", mcp_server_name: "my-tools" }],
});
```

The server's credentials appear in neither entry. They go in a vault that the session attaches.